Two teammates at a game studio have different wishes about file search. Wen is setting up a new laptop and wonders which copy of the search tool Claude Code will use. Dmitri has a reason to keep Claude Code off its bundled copy on his workstation.

The tool in question is ripgrep. Starting with version 1.0.84 (August 18, 2025), Claude Code used its built-in ripgrep by default, so the built-in copy is what Wen gets when she changes nothing. The same release gave people like Dmitri a way to opt out of that behavior by setting one variable to zero:

```
USE_BUILTIN_RIPGREP=0
```

The exact name is `USE_BUILTIN_RIPGREP`, and `0` is the value that turns the default off.